Standing up a cluster for one connector looked excessive to the developer at a craft brewery, whose batch-tracking app already runs in containers on a plain Linux machine. He wants brewers to reach its tools from Claude.

Kubernetes isn't required. MCP tunnels in Claude Enterprise can be deployed on a Linux host with Docker Compose, and Helm on Kubernetes is the other route. The brewery first needs access to MCP tunnels, which it requests from its Anthropic account team.

Docker doesn't check the signatures on the two images, `tunnel-gateway` (the proxy) and `tunnel-client`, so he verifies the release before installing and again before each upgrade. Unless a step says otherwise, Docker Compose commands run in the install's deployment directory. The setup includes testing a tool call, so he follows it through that test instead of stopping once the containers start. An Owner adds any connector that he didn't add during setup.